Kwame teaches an evening programming class and is turning a lesson into a notebook for Anthropic's claude-cookbooks repository. He already has an introduction, setup steps, main content and a conclusion, but he has leftover notes on pitfalls, speed and background reading, and he is unsure whether they belong anywhere.

The cookbook-audit skill, which the repository uses to review notebooks against a rubric, names seven optional sections that a Claude cookbook notebook can add: How It Works, When to Use This, Limitations & Considerations, Troubleshooting, Variations, Performance Notes, and Further Reading. None of them is required. Kwame can place his pitfalls under Limitations & Considerations or Troubleshooting, his speed notes under Performance Notes, and his reading list under Further Reading, and leave out the headings he has no material for.